Anthropic's case study of Adalat AI, an Indian legal-tech nonprofit, describes a justice system overwhelmed by delay. It reports that India has more than 50 million pending court cases and that the average case takes more than 12 years to resolve, so clearing the backlog at the current pace could take centuries. The study also states that 76% of India's prison population consists of people awaiting trial, and that India has roughly 20 judges per million people, against 150–200 in developed countries.